Telling a successful Agent Battle setup from a failed one comes down to two markers in the script output. Success ends with a boxed block reading `OPEN THIS IN YOUR BROWSER`; failure shows `✗`, which comes from a `die()` line and is looked up in the CLAUDE.md playbook. After fixing a problem, Claude repeats `./setup.sh 2>&1`, which is safe because the script is idempotent, and loops until `▸ ready`. If the playbook lacks the error, Claude describes it and asks the participant whether to investigate further. This loop is laid out in the `/cwc-setup` command of anthropics/cwc-workshops.